**Worked example: the Arborgold migration with Caylent Accelerate**

Database migrations are expensive when done by hand. Anthropic's case study of the AWS consultancy Caylent says that leaving a legacy commercial database for an open-source one on AWS means translating thousands of stored procedures individually, at about four hours apiece, by scarce engineers who know both platforms. One migration can run past 10,000 hours before a workload is validated, and many Caylent customers put the work off while technical debt grew. The Arborgold project shows how Caylent Accelerate, Caylent's Claude-based agentic delivery system, approached such a job. It was one of Accelerate's earliest engagements and became the flagship.

**Starting point.** Arborgold, a software company, had carried a SQL Server estate for more than a decade, with 2,500 stored procedures across five database clusters. The target was Amazon Aurora PostgreSQL. By hand, the work came to roughly 2,600 hours.

**Inventory and classification.** The Accelerate pipeline parses the whole inventory, classifies each object by complexity and retires dead code ahead of translation. At Arborgold, this first read showed that 1,850 of the 2,500 procedures were dead code that no workload had touched in years. A manual team would have translated them anyway. Claude retired them.

**Translation and validation.** Claude translates active objects into the target dialect and tests them, and a guardrail agent validates each translation before it commits. Arborgold's active procedures followed this path. The pipeline closes with a summary agent, which writes a business-ready assessment containing time and cost projections.

**Outcome, as the case study reports it.** The migration finished in about 220 hours, described as a 90% cut in engineering hours. Active procedures were translated 66% faster than with the general-purpose AI tools tried without Accelerate. Projected database costs fell 77%.